A quality engineer is tired of searching through files to see which fixes for defective parts are still outstanding. The Claude for Manufacturing plugin gathers them on its Quality command-center page, a live dashboard named the Quality Register. It carries open corrective actions, with the NCR (the nonconformance write-up) and the 8D included by reference, not uploaded. Two of the plugin's numbered workflows, called chains, feed it: Chain 2 and the quality half of Chain 5. The skills that write it are `ncr-writeup` and `root-cause-capa`. Being a live dashboard, it is published to the engineer's Claude artifact store on the first run and updated at the same URL later. If a run cannot publish, the page is offered in the conversation instead.